**A common cause of broken ASM schema compliance**

An Allotrope Simple Model (ASM) file loses schema compliance and semantic context when fields that belong inside nested structures, such as `sample document` or `device control aggregate document`, are written straight onto the measurement document. A `sample identifier` placed beside `measurement identifier` with no wrapper is one case. The field classification guide of the Bio-Research plugin's instrument-data-to-allotrope skill labels correct nesting as critical and names this frequent error "flattening."